**Q: How does Claude Code decide when to give up on an MCP tool call? I'd like to understand the actual mechanism before I change my server.**

Claude Code uses a built-in time limit for MCP tools called the idle timeout. It works like a timer with three rules:

1. The timer starts when Claude calls your tool.
2. The timer goes back to zero every time the tool sends a progress update, a short message that says how far along the work is.
3. If the timer reaches the idle timeout before the tool finishes, Claude Code ends the tool call.

Suppose the idle timeout is five minutes and your tool sends an update at minute four. The timer resets, and the tool has another five minutes to send its next update or return a result.